**Refreshing generated API keys and a more capable Task tool**

Dynamically generated API keys could be refreshed in Claude Code beginning on April 18, 2025, with a time to live (TTL) of 5 minutes. The mechanism for this was `apiKeyHelper`. Performing writes and running bash commands also became available to the Task tool that day. Both changes were delivered in Claude Code version 0.2.74.